Potters who use a glaze-mixing assistant adjust recipes gram by gram, often over dozens of exchanges. The chat needs shrinking, but the latest adjustments contain exact weights that a paraphrase could blur.

Keep-tail compaction on Claude Platform suits this case. It is a variant of on-demand compaction, in which the application asks the Claude API to summarize a conversation. The older turns are replaced by a summary, and the last few turns follow that summary word for word. The morning's talk about kiln firing gets condensed, while the final three weight changes reach Claude exactly as they were written.

The feature is in beta on select models. Requests need the beta header `compact-2026-09-04`, which the Python SDK takes as `betas=["compact-2026-09-04"]` on `client.beta.messages.create`.